A sales-coaching chatbot rewrites its system prompt midway through a conversation whenever the user changes topic. It also saves Claude's earlier replies whole and resends them. The developer wants to know whether Claude can still draw on its previous reasoning after such edits.

In the Messages API, that reasoning travels in thinking blocks, the parts of a response that carry what Claude worked out before answering. Preserved thinking is the name for the checks that determine whether Claude can use the thinking blocks a developer sends back from earlier turns.

Edited history matters to those checks. Changing the system prompt, the tools or earlier messages can make later thinking blocks invalid, and the preserved thinking rules say which edits are safe. He should compare his prompt rewrite against those rules. For ordinary turns, he adds the whole response to `messages` with its thinking blocks unchanged, including the empty ones.